**Two-layer drop shadows in Claude's MCP App style variables**

Three of the drop shadows that Claude's host client offers an MCP App, an interactive interface inside a conversation, stack two layers. The smallest pairs `0 1px 3px 0 rgba(0, 0, 0, 0.1)` with `0 1px 2px -1px rgba(0, 0, 0, 0.1)` and is named `shadow-sm`. The middle one pairs `0 4px 6px -1px rgba(0, 0, 0, 0.1)` with `0 2px 4px -2px rgba(0, 0, 0, 0.1)` and is named `shadow-md`. The largest pairs `0 10px 15px -3px rgba(0, 0, 0, 0.1)` with `0 4px 6px -4px rgba(0, 0, 0, 0.1)` and is named `shadow-lg`.